**`cache_creation_input_tokens` as a sign of stripped thinking**

`cache_creation_input_tokens` is the Claude API usage field that counts tokens written to the prompt cache. In an agent loop with thinking enabled, a spike in this field on turns where a plain user message follows tool use is how thinking-block stripping shows up. The pattern occurs on Claude Opus models before 4.5, Sonnet models before 4.6 and Haiku models through 4.5. Those models remove previously cached thinking blocks on such turns, so the messages after the first removed block drop out of cache.